**Q: Our engineers run Claude Code on Amazon Bedrock, and another group uses Cowork via Google Cloud. Both environments have zero data retention. Where do we enable retention for Mythos-class models?**

Enable it in the cloud environment. Through Amazon Bedrock or Google Cloud's Agent Platform, Claude Code uses your cloud credentials, so it follows whatever retention setting that environment has. Cowork accessed through either provider follows the same rule.

Covered models, meaning Mythos-class models and similarly capable models that Anthropic designates, can be used only once retention is enabled in your cloud environment. The prompts and outputs retained for 30 days stay in your provider's environment.